A clinic's office developer can already search past meetings through Claude, but her wish list has grown: schedule and cancel appointments, handle sign-in, react when a recording event occurs and read a transcript while a call is live.

The `zoom-mcp` skill in the partner-built Zoom plugin (Anthropic's knowledge-work-plugins repository) covers tools on Zoom's hosted MCP server and lists four related skills:

- `zoom-rest-api`: deterministic REST API access, including meeting CRUD (operations such as creating, updating and deleting meetings).
- `zoom-oauth`: OAuth implementation patterns.
- `zoom-webhooks`: event-driven recording and meeting workflows.
- `zoom-rtms`: live media and transcript streams during active meetings.

Scheduling and cancelling go to `zoom-rest-api`, because the current Zoom MCP tool surface exposes no deterministic meeting create, update or delete tools. Meeting CRUD belongs in REST and is handed off from MCP, a pattern described in `examples/meeting-lifecycle.md`.